A shipping port's operations team builds a read-only status screen showing which repositories and domains Claude has been given. The requests come from an ordinary server, not a sandbox, and change nothing, yet they return `403` with no error code.

The organization uses a customer-managed encryption key (CMEK), and that matters in the Claude Tag API, which is in beta and limited to Claude Enterprise organizations. With CMEK, any request for the repositories, plugins, credentials or domain entries of a Claude Tag Bundle can be answered with `403`. Reads are not exempt, which is why a screen that only displays data runs into it.

A scope problem would carry a code such as `api_key_scope_missing`, so swapping keys isn't the first move. The team asks its Anthropic account team which restrictions on Bundle changes apply to the organization.